Three tools with names ending in `_discovery` appear in the tool list of a marketing plugin for Claude: `data_source_discovery`, `accounts_discovery` and `field_discovery`. The same list has two tools with "query" in their names, `data_query` and `get_async_query_results`, as well as `instagram_insights`. All of them belong to Supermetrics Marketing Analytics, which can be added to Claude from the Claude marketplace.